**Q: A colleague on our company's Claude for Work account asked Claude to search the web for lunch spots nearby, and the results were in our city. She never said where she was! How would it know?**

Most likely from her IP address. On Anthropic's commercial products, when members of a team or organization use a feature that benefits from location data, Claude may use their IP address to determine where they roughly are. Using web search to ask Claude for local results is exactly that kind of feature.

The location is coarse-grained, which here means the city or region level. It's an optional use: your administrator can disable it in the Team Plan or Enterprise Plan settings, and your colleague can disable it for herself in her own settings.